`mcp__mcp-registry__audience_information` is the name to add to `disabledBuiltinTools` to turn off the check, in Claude Desktop on 3P 20.24353.0 or later, of whether people outside the organization can read a Google Drive file or folder or would get an email. The tool picker doesn't list this name, either in the in-app configuration window or in the Enterprise Admin Console. An administrator therefore imports the full configuration as JSON with the name added. In the console, the import replaces the configuration, so the imported JSON should start from the current configuration.